The lowest base prices among current Claude models start from $0.10 per million input tokens and $0.50 per million output tokens, and they belong to Claude Haiku 5.5, which has adaptive thinking (the model decides how much to think) and a June 2026 reliable knowledge cutoff. One step up, $2 for input and $10 for output buys Claude Sonnet 5.6, with adaptive thinking always on and an October 2026 cutoff. Context (1M tokens), synchronous max output (128K) and Claude API default effort (`medium`) are identical on both.